An IT manager at a school district wonders how a chat bot learns that a teacher has just pressed one of its buttons in Zoom. The Team Chat webhook guide in the Zoom plugin, a partner-built Claude plugin, explains that Zoom tells the bot's server directly. Zoom Team Chat webhooks are HTTP POST requests that Zoom sends to the chatbot's Bot Endpoint URL, the address where the developer's server receives them, when specific events occur. Slash commands, button clicks and form submissions are examples. The guide draws the flow like this:

```
User action in Zoom → Zoom sends webhook → Your server processes → Send response
```

When the teacher clicks, Zoom sends a webhook to the Bot Endpoint URL, the district's server processes it, and that server sends the response.